For a smart-home automation builder that uses Claude, each test case comes with a room photo, a vector wiring diagram, a device list and a script. The developer plans to paste all of it into the prompt text so that reviewers can see it, and worries about very long pages.

Attachments in a hillclimb eval report handle this. Under the hillclimb state schema (v2), `report.html` renders kinds `image` and `svg` inline and puts kinds `json`, `text` and `code` in a `<pre>` block. Every attachment kind gets a Hide/Show toggle, so a reviewer can collapse a long device list.

```json
"attachments": [
  { "kind": "image", "ref": "inputs/hall.jpg" },
  { "kind": "svg",   "ref": "inputs/wiring.svg" },
  { "kind": "json",  "ref": "inputs/devices.json" },
  { "kind": "code",  "ref": "inputs/scene.js" }
]
```

Paths under 2 MB are inlined at build time, and larger files become a download chip.